**A worker crashes after compacting**

A worker serving an Opus 5.5 conversation compacts on the client, keeps a verbatim tail, and then crashes. Its replacement must send exactly the bytes the first worker was sending. That works when the rule depends only on the stored compacted transcript, namely that assistant turns older than the compaction boundary carry no thinking. If the replacement rebuilds from storage where the thinking still exists, a saved marker has to tell it what to strip. In Claude API preserved-thinking terms, this is a deterministic thinking strip.